**Your plugin is validated and on GitHub: how to submit it**

After a Claude plugin passes validation and its files are in a public GitHub repository, the remaining step toward a listing in Anthropic's directory is submission. Not everyone can do this, because the directory sets plan and role requirements for submitters. If you qualify, open the developer portal at claude.ai/directory/manage, select **Submit new**, and pick **Plugin bundle**.